Claude Haiku 4.5 is unable to read thinking blocks, the content blocks that carry reasoning, when Claude Haiku 5.5 produced them. If a Messages API request to Claude Haiku 4.5 contains such blocks, the API drops them and returns no error. A fallback that moves a conversation from `claude-haiku-5-5` to `claude-haiku-4-5` therefore has those blocks removed silently, and Claude Haiku 4.5 continues without the reasoning they held.